**Questions and Answers on the Kpler Plugin in the Claude Marketplace**

*What subjects does the plugin cover?*
Its listing describes an MCP (Model Context Protocol) connector to Kpler's maritime and commodities intelligence. The areas it names are trade flows, which it calls analyst-verified, along with AIS (Automatic Identification System) vessel tracking, port calls, refinery operations, freight markets, compliance risk, and supply/demand balances.

*Which tools deal with cargo and trade?*
That group includes `kpler_get_flows` and `kpler_get_trades`, the port calls tool `kpler_get_port_calls_v1`, and `kpler_get_lng_diversions`, where LNG means liquefied natural gas. Two fleet metrics tools also belong here: `kpler_get_cargo_fleet_metrics` and `kpler_get_fleet_metrics_vessels`.

*Is there anything for compliance risk?*
Yes. The connector has a pair of compliance and risk tools, named `kpler_get_compliance_screening` and `kpler_get_vessel_risks`. Compliance officers are among the users the listing says it was built for, next to analysts, traders, and operators who already use Kpler day-to-day.

*Does a user need to know API syntax or SQL?*
No. The listing's instruction is to "Ask questions in plain English instead of writing API calls or SQL."

*Could Claude change something in Kpler through the connector?*
It cannot. The listing states: "All operations are read-only; the connector cannot modify any data in Kpler's systems."